It is Monday, and Rafael, a vice president on a deal team, faces two jobs this week. He must assemble a presentation for a prospective client, and he must get his managing director ready for three client meetings.

Claude for Financial Services, the GitHub repository anthropics/financial-services, has two agents under the function it calls coverage and advisory, one for each job. The Pitch Agent works end to end, going from comps (comparable companies), precedents and an LBO (leveraged buyout) analysis to a branded pitch deck. The Meeting Prep Agent produces a briefing pack before every client meeting.

Rafael would use the Pitch Agent for the presentation and the Meeting Prep Agent for the three meetings. Each plugin bundles the skills it uses. What the agents produce is draft work staged for human sign-off, so his team still reviews it.